Students ask a university's course-advising chatbot to lay out four possible schedules, and since the move to Claude Fable 5.1 the options arrive tangled in running text. The system prompt still holds an old line forbidding bullets and bold.

Rules like that were written because earlier models overused bullets and bold in chat. Claude Fable 5.1 tends the other way: less bold, and fewer headers, lists and quotation marks. The developer should delete the old line or replace it with a rule that says when formatting fits:

```text
Use lists and bullet points when asked to, or when the content is multifaceted enough that they help with clarity. If the person explicitly requests minimal formatting, always format your responses without bullet points, headers, lists, or bold emphasis, as requested. In conversational, personal, or emotional exchanges, keep to plain prose.
```

Under it, four schedules can be listed, while a student upset about a failed exam gets plain prose.